An `mcp_oauth` vault credential is how the Sentry triage quickstart for Claude Managed Agents (`managed-agents/sentry` in anthropics/claude-quickstarts) authenticates to Sentry. The credential is keyed to `https://mcp.sentry.dev/mcp`, Sentry's hosted MCP server, and it is refreshable: Anthropic attaches it to the agent's connection to that server and renews it with the stored refresh token. The session's sandbox never holds a Sentry token.